A test command that fails to start proves nothing about a code change, and a syntax-only check doesn't count as real verification either. When the only obstacle is that declared dependencies are absent, Claude Sonnet 5.5 is directed to install them with the project's own package manager and lockfile, as with `pip install -r requirements.txt` or `npm install`, unless told not to install them. It must never use sudo or the system package manager. These rules belong to the verification paragraph recommended for the model's system prompt.